When two AI assistants need to exchange messages, a human does not have to relay them. The Agent2Agent protocol is the route by which the pair can message each other directly, as described for two assistants that are both on the same service. That service is Inkbox, a plugin whose Claude marketplace listing states this capability.